**I saw an IDC study on the business value of Claude Code. That was fully independent and covered hundreds of companies, right?**

Not on either count. Anthropic sponsored the IDC study, and it covered four enterprises. IDC looked at how those four companies use Claude Code across the software development life cycle and at the value they have realized from it. Anthropic shares the findings under the title "Understanding the business value of Claude Code." If you cite the study, say that Anthropic sponsored it and that it draws on four enterprises.